Before a startup's chief financial officer lets a lawyer recommendation shape a hiring decision, he asks a simple thing: whose opinions are these, and how many people stand behind them?

For TopCounsel, a plugin in the Claude marketplace that recommends outside counsel, the answer is The L Suite. The L Suite makes the plugin and describes itself as "the leading community of 5000+ inhouse counsel." In-house counsel are lawyers employed by a company, and outside counsel are the external lawyers such companies hire. Both the word "leading" and the figure of 5000+ are The L Suite's own description of its membership. The community matters to the officer's question because TopCounsel's recommendations are based on insights and rankings from The L Suite, so they trace back to a body of more than 5,000 company lawyers, by its own count.